An energy retailer's daytime chat assistant looked healthy all afternoon after the platform team limited its Claude organization to known networks, so the engineer wants to close the ticket. A nightly job that classifies meter-reading emails runs from a different host and hasn't started yet.

Closing now is premature. With IP allowlisting, in beta, a missed address shows up only when a request from it is rejected with a 403 `permission_error`. On the Messages API, the message reads `Your IP address isn't in this organization's allowed range.`

Two delays can hide the problem. Changes can take up to 15 minutes to apply, so an immediate test may not reflect the new list. Jobs that run only daily or weekly produce no errors until their next run. The engineer should keep watching for these 403 responses until each scheduled job has run, and add any address that was missed.